Removing a plugin in Claude does not disconnect a connector that came with it. Some plugins package skills together with a connector, and when you remove such a plugin the connector remains connected. Disconnecting it is a separate step that you perform yourself. This applies in the unified Plugins experience, where plugins, skills, and connectors are all found, added, and managed from a single Plugins page on the web and in Claude Desktop.